Sometimes the reply content is not enough, and a developer wants the headers that the Claude API sent with it, such as `request-id`. In the Anthropic Python SDK, raw headers and other response metadata are reached by making the call through `.with_raw_response`. You still pass `model`, `max_tokens` and `messages`, and the returned object has a `headers` attribute with a `get` method.

```python
import anthropic

client = anthropic.Anthropic()
raw_response = client.messages.with_raw_response.create(
    model="claude-opus-5-6",
    max_tokens=1024,
    messages=[{"role": "user", "content": "What is the capital of Peru?"}],
)
header_value = raw_response.headers.get("request-id")
```